**Choosing a homepage that covers `app.` and `auth.` hostnames**

To have both `app.example.com` and `auth.example.com` covered for a Linked billing app (Claude Platform OAuth, beta), put the app's homepage on the parent, `example.com`. If the homepage is on `app.example.com` instead, a redirect URI at `auth.example.com` falls outside it, because that hostname sits beside the homepage's domain rather than beneath it. This is the sibling subdomain case, and it matters for organizations without invoiced billing, whose apps are subject to domain checks in the Claude Console.